**Access Transparency and the PHI rule for customer-linked workspaces**

Access Transparency is one of the things that Enterprise Frontier Safeguards (EFS) changes on a Claude Platform workspace linked to a customer. EFS turns it on, and it stays on permanently for that workspace. EFS makes other changes as well, and it has a rule against protected health information (PHI). Review the full set of changes and that rule before you create the workspace.